List endpoints in the Claude API return paginated results, and responses often contain more fields than a shell script needs. Someone moving from `curl` to the `ant` command-line tool gets help with both. Paging through a list endpoint is automatic. Narrowing a response down to particular fields takes no separate utility like `jq`, since the CLI carries its own query for that purpose, named `--transform`.